**Gamma**

Gamma is an AI design partner for creating presentations, websites, social media and documents. It is one of the businesses in the Powered by Claude directory on claude.com, a curated list of companies that use Claude, and it carries the tags Communications, Business intelligence, and Data and analytics. Its listing states that over 50 million users create 700,000 presentations and assets daily.